**Questions and answers: Eric Wendelin's Code with Claude session on Netflix**

*Which session did Eric Wendelin present at Code with Claude?*
Wendelin was the speaker for "The AI-native engineer: How Netflix moves engineers up the Claude Code maturity ladder," a session about Netflix's use of Claude Code.

*What was the talk billed as covering?*
The listing promised a walk through "the proficiencies and skills, the infrastructure for measuring them, and what we learned along the way." The proficiencies and skills belong to Netflix's maturity model, and the lessons are Netflix's own.

*Was measurement part of the agenda?*
Yes. Beyond naming the proficiencies and skills, the session was advertised as covering the infrastructure used to measure them.

*How many developers are involved?*
The session listing puts the number at 3,000+, the population across which Netflix scales Claude Code.

*What does Netflix's maturity model separate?*
As the listing words it, the model tells "uses AI" apart from "productively changes how software gets built." The first phrase describes use of the technology. The second describes a productive change in the way software is made.

*How do the model and the developer count relate?*
The listing presents the maturity model as the means of scaling: Netflix extends Claude Code across its 3,000+ developers using the model. The "maturity ladder" in the session title refers to moving engineers up through it.